`enforcement_actions` on a Claude Platform user profile holds only the actions that are open now. An enforcement action is a restriction or ban from Anthropic, and it drops off the list once it ends. The field therefore doesn't serve as a history of past enforcement. If you need such a history, store the actions you read from the API.